A Claude Managed Agents (beta) session needs an agent that already exists, and you can see which agents exist without using an SDK. Send a GET request to `https://api.anthropic.com/v1/agents`, the URL that also creates agents when called with POST. The header array below is the common Managed Agents set, and it contains the `managed-agents-2026-04-01` beta header.

```bash
HEADERS=(
  -H "Content-Type: application/json"
  -H "x-api-key: $ANTHROPIC_API_KEY"
  -H "anthropic-version: 2026-10-21"
  -H "anthropic-beta: managed-agents-2026-04-01"
)

curl https://api.anthropic.com/v1/agents \
  "${HEADERS[@]}"
```